**Presenting soon. Any way to rehearse my interpretation of a correlation matrix?**

Have Claude quiz you on it. After Claude builds a correlation matrix from your CSV in the Claude app, send something like:

```text
Quiz me on the matrix. Show me a few cells and ask what I'd conclude — catch me if I read causation into a confound.
```

Claude chooses cells from the grid, you state what you would conclude from each, and Claude points out overclaims. A typical one is treating a correlation as cause and effect when a confound, meaning another variable behind the pattern, could explain it. The slip gets caught in the conversation before your committee or other audience spots it.